Claude 4.5 and earlier models are the only ones on which the Claude API accepts a prefill, an `assistant` message written by the developer and placed last in `messages`. The exception is a model that is retired on the platform in use, because all requests to a retired model fail. Every other model, such as Claude Sonnet 5.6 or Claude Haiku 5.5, returns a 400 error. Those models need an alternative, such as structured outputs or a system prompt instruction.